Someone running a small 3D-printing farm wants to ask in plain language which printers are idle. A vendor hosts the queue tools on a remote MCP server at `https://example/sse`, and the owner wants the smallest Python request that lets Claude reach them.

The MCP connector fits: it is a beta feature of the Claude Messages API in which Anthropic opens the server connection itself. The call goes through the beta namespace and adds three things to the usual `model`, `max_tokens` and `messages`. `betas` carries the flag, `mcp_servers` defines the connection, and `tools` holds a toolset that points at the server.

```python
client.beta.messages.create(
    model="claude-opus-5-6", max_tokens=1024,
    betas=["mcp-client-2025-11-20"],
    mcp_servers=[{"type": "url", "url": "https://example/sse", "name": "example-mcp"}],
    tools=[{"type": "mcp_toolset", "mcp_server_name": "example-mcp"}],
    messages=[{"role": "user", "content": "Which printers are idle?"}],
)
```

The string `example-mcp` appears twice because `mcp_server_name` must match the server's `name`.